**Q: The token is valid but doesn't have the scope my MCP tool needs. 401?**

Use `403 Forbidden`. In Model Context Protocol (MCP) authorization over HTTP, `401` is the answer for a missing, invalid or expired token. For a valid token that lacks a scope, the MCP server should send a `403` with an `insufficient_scope` challenge:

```http
HTTP/1.1 403 Forbidden
WWW-Authenticate: Bearer error="insufficient_scope",
                         scope="mcp:tools",
                         resource_metadata="https://your-server.com/.well-known/oauth-protected-resource/mcp"
```

The MCP client should respond by starting a step-up authorization flow, which is a new authorization request for more scopes. It asks for the scopes in the challenge together with the scopes it requested earlier. The client should also limit how often it retries.